Estimating the work for a vintage-camera appraisal app, an engineer must decide which of Claude's tools need execution code: web search for recent prices, a shell tool, and a custom catalog lookup.

The Claude API splits these into two groups. Web search is a server tool, which Anthropic runs inside the API. The app sees the call as a block like this, along with its result, and neither executes it nor sends a `tool_result`:

```json
{
  "type": "server_tool_use",
  "id": "srvtoolu_01A2B3C4D5E6F7G8H9",
  "name": "web_search",
  "input": { "query": "latest quantum computing breakthroughs" }
}
```

Client tools are run by the app's own code and produce `tool_use` blocks that the app answers with `tool_result` blocks. The catalog lookup is a user-defined client tool. The Bash tool is also a client tool, even though its schema comes from Anthropic, so both need execution code.